Red covers 0–13 days with today counted in, orange covers 14–44 days, and yellow covers 45–89 days. These three bands rank contract cancellation deadlines by the value of `cancel_by_effective - today`, the number of days left until the last business day on which notice takes effect. Anything at 90 days or beyond stays out of the default 90-day report unless the user passed `--horizon` with a value above 90. The bands belong to Mode 2, the "what's coming up" report of the renewal-tracker skill in Anthropic's claude-for-legal commercial-legal plugin.